**Placement logic of the automatic breakpoint**

The automatic breakpoint is the prompt cache breakpoint that the Claude API positions by itself when a request has a top-level `cache_control` field. It lands on the last cacheable block, and it shifts forward as new turns are appended. A final block that is not an eligible target causes a silent backward walk to the closest eligible block. Should no block qualify, automatic caching is skipped for that request.

```json
"cache_control": {"type": "ephemeral"}
```